**The public interface of the C++/CLI `ZoomSDKManager`**

`ZoomSDKManager`, the C++/CLI wrapper for the Zoom Video SDK in the Zoom plugin's WinForms guide, offers C# code three managed events and three methods. `SessionStatusChanged` carries `SessionStatusEventArgs`, while `PreviewVideoReceived` and `RemoteVideoReceived` both carry `VideoFrameEventArgs`. The methods `Initialize`, `JoinSession` and `StartVideo` each return `bool`.

```cpp
event EventHandler<SessionStatusEventArgs^>^ SessionStatusChanged;
event EventHandler<VideoFrameEventArgs^>^ PreviewVideoReceived;
event EventHandler<VideoFrameEventArgs^>^ RemoteVideoReceived;

bool Initialize();
bool JoinSession(String^ name, String^ token, String^ user, String^ pw);
bool StartVideo();
```